Kwame is designing a talk show app for Zoom. He assumes that when the host rearranges the guests on her own screen, the job is done for everyone, and he wants to check this before writing code.

The Immersive Experiences guide in the Zoom plugin for Claude, in Anthropic's `knowledge-work-plugins` repository, describes a different arrangement. In an immersive experience built on the Zoom Layers API, which replaces the gallery view with a custom layout, all participants must be in immersive mode and rendering the same layout. The host typically controls layout changes and broadcasts them through the developer's own backend, with Socket.io or WebSocket.

Kwame therefore plans two things. Each participant starts immersive mode with `zoomSdk.runRenderingContext({ view: 'immersive' })`, and his backend carries the host's layout changes to the participants so that they draw the same positions.